Users on Claude Desktop 19.39161.0 or later may be unable to add plugins from a pinned, HTTPS-hosted plugin marketplace after an administrator publishes an update. In Claude Desktop on 3P, this happens while the pin on the device doesn't match the hosted `marketplace.json`. The full rollout for a `url` marketplace has three parts: publish the new archive, change its `url` and `sha256` in `marketplace.json`, and, for a pinned marketplace, deploy a configuration with the new pin. That pin is the `manifestSha256` value.